# Case comparison: two teams, one model, different tolerance for extras

Two teams run Claude Sonnet 5.5 as a coding agent through the Claude API, both at `max` effort after measuring a quality gain there, which is the condition for using `xhigh` or `max` at all. How much the model does unprompted depends on effort and on the request, and each team steers it with the effort level and the system prompt.

**The library team** objects to large diffs. Claude Sonnet 5.5 tends to add tests, documentation, and small supporting files in the repository's style at every effort level, more so at higher ones, while the requested change stays close to the ask. Most teams welcome those additions, but this team wants only what it requested, so it adds one paragraph:

```text
When the work the user asked for is done and checked, stop and report. Don't add features, tests, files, docs, or refactors that weren't asked for. If you think one would help, mention it at the end instead of doing it.
```

At `xhigh` and `max`, this trims the additions and makes changes smaller overall.

**The payments team** likes the extra tests but objects to session length. At these levels thinking and replies run much longer, and the model may review its own finished work, launch subagents if the harness has them, and fix nearby issues. The team adds:

```text
When the work the user asked for is done and its checks pass, stop and report. Don't start extra rounds of review or hardening on your own, and don't launch reviewer subagents unless the user asked for a review. If you think a deeper review is worth doing, say so at the end.
```

In testing on coding tasks at `max`, this ended reviewer subagent launches and lowered session cost by about a third with quality unchanged. The main agent still starts an occasional review round. Both teams send routine tickets to `high` or below, where such reviews are rare.